Confirming that your AWS credentials are valid is the check to make when Claude Code can't load them for Amazon Bedrock. The symptom is the message `Could not load credentials from any providers`, which appears in a Claude Code setup that uses Bedrock as its cloud provider and probably points to an unauthenticated AWS CLI in that shell. The command that performs the check is `aws sts get-caller-identity`.